**Can I use a short name like `tasks` as a key in my MCP server's `extensions` capability? And what goes in the value?**

A bare name is not allowed. In the Model Context Protocol (MCP) 2026-07-28 schema, keys in the `extensions` field of `ServerCapabilities` MUST follow the `_meta` key naming rules, and the prefix is mandatory. The keys are extension identifiers, such as `io.modelcontextprotocol/tasks`.

The field lists the optional MCP extensions that the server supports, and it has this type:

```ts
extensions?: { [key: string]: JSONObject };
```

Each value is a settings object for that particular extension. When the server supports an extension with no settings, the value is an empty object, `{}`.